A senior partner named Owen spends much of his week marking up first drafts and rarely gets to the bigger conversations with his teams. He wonders what leaders at a firm using AI for feedback said had changed.

Ben Chan, Chief Operating Officer of Quantium, described the shift in Anthropic's case study. He said Claude had fundamentally changed Quantium's approach to coaching and development, and he named an effect for each group: "Teams are getting more frequent, consistent feedback, and our leaders can focus on deeper strategic conversations instead of basic review cycles." Quantium had also built AI digital twins of its leadership team, which give team members feedback before they present work to executives. The benefits Owen is reading about are Chan's account of Quantium's experience.